To open Claude Code from a URL in the home directory with nothing typed in the prompt box, the shortest deep link is enough:

```text
claude-cli://open
```

Controlling the starting directory or the prompt text means appending query parameters to that same base. Claude Code deep links offer three of them, named `q`, `cwd` and `repo`, and none is required.